**Q: I symlinked my project's `CLAUDE.md` to a file on our team share at `\\server\share`, and Claude Code acts as if it isn't there. Did I break the link?**

The link may be fine; Claude Code deliberately doesn't follow it. When a `CLAUDE.md` symlink or a symlink in `.claude/rules/` points at a network path, the linked instructions don't load. The reason is that looking up such a path can contact the host it names.

Network paths include UNC shares like `\\server\share` and paths under `/net` or `/Network`. One exception applies: `\\wsl$` paths aren't counted as network paths, so this restriction doesn't apply to a symlink pointing at one.